Marta builds a kitchen assistant that answers questions from a restaurant group's recipe cards. She sends each card to the Claude API as raw text with citations turned on, and the references point at individual sentences. She wants to decide for herself how large each quoted piece is.

The citations feature, which returns structured references to the passages behind an answer, treats document types differently. A plain text document is split into sentences automatically. A custom content document leaves the splitting to the developer, so Marta gets complete control over citation granularity, meaning how big a cited passage is. She switches by giving the document block a `source` whose type is `"content"`. In the Anthropic Python SDK, with `recipe_text` holding one card:

```python
document = {
    "type": "document",
    "source": {"type": "content", "content": [{"type": "text", "text": recipe_text}]},
    "title": "Mushroom Risotto",
    "citations": {"enabled": True},
}
```

Citations work on all current Claude models.